**Before I design around it: will Claude Managed Agents turn away a compiled artifact or anything else that isn't readable text?**

File format isn't a restriction. An agent in Claude Managed Agents (beta) can work with any file type mounted in its sandbox, and that covers binary files along with text. For binary content, the agent does the processing with appropriate tools. You upload and mount such a file exactly as you would a CSV, for example in Python:

```python
file = client.files.upload(file=Path("build.bin"))
resources = [{"type": "file", "file_id": file.id, "mount_path": "/build.bin"}]
```

The limits to plan for lie elsewhere: 500 files at most per session, and mounted copies are read-only. Amazon Bedrock supplies session files without the Files API.